`test-e2e`, a job in `test.yml` of the anthropics/claude-agent-sdk-python repository, is a listed exception to the rule that jobs calling Claude use a firewall runner. It runs on Linux, macOS and Windows. Its matrix uses `ubuntu-24.04-firewall` for Linux, but GitHub offers no such runner for the other two systems. There the tests go through `.github/scripts/run-e2e-firewalled-macos.sh` and `.github/scripts/run-e2e-firewalled-windows.ps1`, as a separate non-administrator user whose outbound traffic the OS firewall limits to the Claude API.